**`$.ui.invalidate('ui.render')` in a Claude Code mod**

`$.ui.invalidate('ui.render')` asks Claude Code to draw its interface again. It belongs to the `$.ui` namespace of the mods API, the `$` object passed to every hook (event handler) of a mod in Claude Code v2.1.287 or later. The example mod `first-mod` calls it in its `tool.call` hook, which runs whenever Claude is about to use a tool, so the updated count appears.

```javascript
on('tool.call', async ($, e, next) => {
  calls += 1
  $.ui.invalidate('ui.render')
  return next(e)
})
```